A guest, in the backend guide of Claude Commerce Agents (Anthropic's anthropics/commerce-agents repository), is treated as a principal, the identity a session is started with. The session is marked as a guest session. If a read requires an account, as order history and saved addresses do, the backend raises an exception, and the deployment's executor subclass converts it into "ask the customer to sign in". Signing in starts a new session. The repository's example hosts stand in for real sign-in by accepting a demo profile id at session start.